**Q: A coworker told me Manual is the only "correct" way to run Claude Code, and another says everyone should use Auto. Who's right?**

Neither one, because there is no right or wrong choice among Claude Code's permission modes. The choice depends on how much oversight you're comfortable with. Pick Manual mode if you want Claude to ask before each file edit or command. Auto-accept mode fits if you're fine with file edits and common filesystem commands like `mkdir`, `mv`, and `rm` going through automatically while other commands wait for you. Auto mode suits you if you'd skip routine prompts and let a background safety check screen most actions. Shift + Tab cycles between them.